An office manager at an architecture firm added a new hire to the company's Claude Team plan on November 12, 2026. The newcomer asks why colleagues have a free way to restore their Fable usage and he has none.

The reason is the cutoff for Fable limit resets in the Claude Fable 5.2 launch offers. Resets, which give back usage spent on Fable models, go only to accounts with paid billing in place before November 9, 2026 at 10:00 am PT. For Team and Enterprise seats there are two conditions: the organization's billing must have been in place by then, and the seat holder must have joined the organization before then. The new hire joined three days late.

Trials have their own rule. A subscription that began before the cutoff but is still in a free trial gets its resets once it converts to paid. Self-serve Team trials count as paid.